Draft instructions at a wedding-venue marketplace list three renewal steps: create a new certificate authority, upload it through the web dashboard, then issue a certificate from it. They cover the host that exposes a venue-calendar MCP server to Claude, which was set up by hand with `openssl`.

The first two steps should go. This host runs an MCP tunnel on Claude Platform (research preview), deployed with Docker Compose in the manual flow, meaning without programmatic access. Anthropic verifies the tunnel's inner TLS handshake against the certificate authority (CA) registered in the Claude Console, and renewal does not change that CA.

The team keeps `data/ca.crt` and `data/ca.key`, signs a new server certificate with that existing CA, and replaces `data/tls.crt` with the result. The tunnel's proxy polls the certificate file and reloads it without a restart.